**We're adding a subsidiary's Claude organization under our parent organization. Will my existing key tag its claude.ai projects too?**

No, that organization needs a key of its own. Requests to the project tag endpoints use an Admin API key, and each Claude organization linked under a parent organization needs its own Admin API key. Sharing a parent doesn't let one key cover several linked organizations.

In practice, record which organization each project ID belongs to, then send each request with the matching key. A job that tags projects in two linked organizations uses two keys. Project tags are in beta, and the beta header is `ce-project-tags-2026-10-09`.